Marcus, a cloud administrator at a retailer, worries that one of the roles he gave Claude might be broad enough to let it create a fresh Google key. He would like a second safeguard behind his permissions.

Claude Tag's **Connect a Google Cloud identity** dialog has one: the **Block requests that mint new credentials** checkbox, selected by default. With it selected, Agent Proxy, which attaches the Google credential to Claude's requests outside the sandbox, refuses calls made with this identity to Google endpoints it recognizes as creating keys, tokens, or other credentials. It refuses them even if IAM would allow the call.

Marcus leaves the box selected, but he still narrows the role. The block is best effort: it may not catch some calls that create or read keys, passwords, or tokens, and it doesn't replace least-privilege IAM.